Folders, rather than a Skills API upload or a mounted GitHub repository, are the source of skills on one of the platforms that support Claude Managed Agents in beta. That platform is Amazon Bedrock. A developer building there who wants to give an agent skills (reusable, filesystem-based domain expertise) provides them through folders and does without both of the other mechanisms.